# Lab Exercise: Comparing Effort Levels Without Editing the Agent

**Goal.** Run one saved agent at different effort levels in Claude Managed Agents (beta), using the Python SDK's `client.beta.sessions.create`, while the stored configuration stays untouched.

**Background.** Effort is a field of the agent's `model` object. Assume `agent_abc123` was created with `{"id": "claude-opus-5-6", "effort": "high"}`. The accepted levels are `low`, `medium`, `high`, `xhigh` and `max`, and `"max"` may also be spelled `{"type": "max"}`.

**Step 1: the baseline.** A bare ID such as `agent="agent_abc123"` resolves to the latest version, which could differ between runs if a teammate updates the agent. Pin the baseline:

```python
agent={"type": "agent", "id": "agent_abc123", "version": 3}
```

**Step 2: a variant.** The `agent_with_overrides` form replaces chosen fields for one session only. Its `version` is optional, and supplying it here keeps the comparison on version 3:

```python
agent={
    "type": "agent_with_overrides",
    "id": "agent_abc123",
    "version": 3,
    "model": {"id": "claude-opus-5-6", "effort": "low"},
}
```

This session runs at `low`. Repeat the step with `medium`, `xhigh` and `max`.

**Step 3: predict the result.** Remove `"effort": "low"` from the override and leave the `id`. Which level applies?

*Answer.* The session uses the default effort level of `claude-opus-5-6`. The agent's `high` is not inherited once `model` is overridden, so a variant that should run at `high` has to say so in its own `model` object.

**Extension.** The same form also accepts `system`, `tools`, `mcp_servers` and `skills`, each optional. Use `system` to try a different prompt in a single session.